A nursing student does most of her revision on the bus, with only her phone. On her laptop she had seen Claude answer with small quiz questions laid out as cards, and she wondered whether the phone app could do the same.

Anthropic's claude.com changelog entry "Quiz, translation, and link cards on mobile" answered that question. It announced that the Claude apps for iPhone and Android can answer with quiz, translation, and link cards, like those on claude.ai. The image in the entry showed the iPhone app with a quiz card, the wrong pick marked in red and the right answer, Oxygen, marked in green. The entry described the cards as rolling out.